**Connector and extension allowlist for Claude Enterprise**

An allowlist of approved connectors and extensions is a governance measure that Anthropic recommends Claude Enterprise administrators maintain as usage grows. It records which connectors and extensions the organization has approved for use with Claude. Requests for new ones are routed through the organization's standard IT governance process. The allowlist sits alongside other scaling-phase governance steps such as retention policy reviews and usage guardrails.